Onboarding and guidance on the plugin's workflow have their own skill in the Claude plugin Google Tag Manager by Markifact. A user who needs to learn how to select connections and accounts, how to work with files, or how to discover marketing operations and run them with the Markifact plugin is the case it is meant for. That skill is named getting-started.